An office manager at a dental practice finds a key for a website-auditing service in the handover notes of a colleague who has left. She doesn't know where the account stands and would like to find out before planning an audit of the practice's site.

The Website Auditor plugin for Claude, which checks how sites show up in AI assistants and runs technical audits, has a tool for this. `check_upgrade_status` reports a user's standing, and it does so with any valid key. As long as the key she found is valid, the tool can report on it.

Her standing matters because auditing one's own site requires a Website Auditor subscription, at $10/month. Running `check_upgrade_status` with the key is the way to have that standing reported.